Soil reports for a farm-advisory app are interpreted by Claude Opus 4.6. Wanting deeper reasoning on tricky samples, the developer raises the allowance for thinking to 10000 tokens and leaves the output cap at 1000, where it sat when replies were short. Every request now errors.

The app uses extended thinking, where `budget_tokens` sets the thinking budget and `max_tokens` is the request's token cap. On Opus 4.6 and earlier Claude models, the Claude API requires `budget_tokens` to be less than `max_tokens`. A budget equal to the cap is also wrong, since the budget must be strictly smaller.

```
# Wrong: budget_tokens must be < max_tokens
thinking: budget_tokens=10000, max_tokens=1000  -> Error!

# Correct
thinking: budget_tokens=10000, max_tokens=16000
```

The developer keeps the 10000-token budget and raises `max_tokens` to 16000, and the request is accepted. Lowering the budget below the existing cap would also satisfy the rule.